Revocation or disabling of a customer-managed key (CMEK), the encryption key an organization keeps in its own key management service and attaches to a workspace, usually prompts an email from Anthropic. The recipient depends on the platform. On Claude Platform, the message usually goes to the organization's members who can manage encryption keys. Two offerings differ: for Claude Platform on AWS and for Claude Models on Google Cloud (Anthropic managed), it usually goes to the person who completed the organization's setup instead.